Before writing any reporting code, a developer at a city transit agency lists what a per-depot breakdown of Claude Enterprise spend depends on. The depots have their own claude.ai projects, but nothing yet links a project to a budget line.

Two things come first for a Usage and Cost Analytics API report by project tag, a beta feature with the header `analytics-usage-cost-2026-08-24`. The organization needs access to project tags, the key-and-value labels such as `cost_code` = `CC-4410`. The Claude support article "Track spend by cost code with project tags" says who has access, how to set up tags, and which products record a project.

Then the tag must be set on the projects, either in claude.ai or through the Admin API. Timing matters: usage counts toward the value that its project had when it occurred, so tagging later doesn't move earlier usage.